**More retries for one important call only**

*Most of my Claude requests are fine with the defaults, but a nightly summary should try harder before failing. Do I need a second client? (TypeScript SDK, `@anthropic-ai/sdk`.)*

One client is enough. The Anthropic TypeScript SDK accepts `maxRetries` per request, in an options object passed as the second argument, separate from the message parameters:

```typescript
await client.messages.create(
  {
    max_tokens: 1024,
    messages: [{ role: "user", content: "Summarize today's notes" }],
    model: "claude-opus-5-6"
  },
  { maxRetries: 5 }
);
```

Your other calls stay at the default of 2. The same option on the constructor sets the default for every request from that client, and `new Anthropic({ maxRetries: 0 })` disables retries.